A bioinformatician at a small biotech company is preparing single-cell data from several batches and has to decide how many genes to keep before training a model. The scvi-tools skill in Anthropic's bio-research plugin gives a range as one of its critical requirements: use 2000-4000 highly variable genes (HVGs).

The skill's code does this in two steps on the AnnData object `adata`:

```python
sc.pp.highly_variable_genes(adata, n_top_genes=2000, batch_key="batch", layer="counts", flavor="seurat_v3")
adata = adata[:, adata.var['highly_variable']].copy()
```

The first line selects the genes. It asks for 2000 with `n_top_genes`, the low end of the recommended range, reads raw counts from the `counts` layer, passes batch information with `batch_key="batch"`, and uses the `seurat_v3` flavor. The second line subsets the data to the genes flagged in `adata.var['highly_variable']` and copies the result, so that training proceeds on the reduced gene set.